**Keeping an eval suite close to real use**

Live traffic exposes what a Claude application's test suite misses, and each real failure added to the suite narrows that gap. The failures are found in the graded sample of production requests, where an LLM judge (a second model scoring answers against a written rubric) flags the incorrect ones. A flagged answer has no expected answer yet, so you supply one. Once that input and its expected answer join the full suite, they count as a new eval case.